**Q: If one of my Claude Managed Agents sessions hits its spending limit, do I lose the work? And how would my server even find out?**

The work stays intact; the session pauses at its cap. To be notified, register for the `session.budget_reached` webhook, which applies to sessions that run with a budget. It fires once, when the session's list cost reaches the cap, and it carries the session id. A supervisor process can then decide per session: raise the budget so it continues, or leave it paused and page an operator. In a Python handler, where `event` is the parsed webhook body:

```python
session_id = event["resource_id"]
if event["event_type"] == "session.budget_reached":
    review_budget(session_id)
```

`review_budget` is your own function that looks up the session, decides and acts.